**Must the agent reply before the tool result comes in?**

It can, but it doesn't have to. In a Claude Managed Agents (beta) session with async tools, a response that lands before an open call's result shows the feature at work, and a response that lands afterward is also a valid order. Clients shouldn't assume either one. To try it, leave a tool call open, send a `user.message` event, and watch the event stream for an `agent.message`.